Priya maintains an open-source Elixir library in her evenings. When she works with Claude Code on a change, she would like it to see what the compiler is complaining about as the code changes and to find its way between modules with knowledge of the language.

Enabling the Elixir LS plugin gives Claude Code access to three capabilities, all powered by the ElixirLS language server: real-time compiler diagnostics, code navigation and language-aware analysis. Diagnostics are the compiler's reports about the code, such as warnings. These capabilities come from ElixirLS, so they depend on the plugin being enabled. Priya needs Elixir and Erlang installed, plus ElixirLS itself, and the plugin then activates automatically when she works with Elixir files.